Sending only `["POST"]` to extend a default allow entry in a Claude Tag Bundle would drop `GET`, `HEAD`, and `OPTIONS` from that entry. The cause is how updates treat lists in the beta Claude Tag API, which is open only to Claude Enterprise organizations: a submitted list overwrites the saved one. To let Claude send `POST` requests to the allowed host while the three default methods keep working, the update must repeat them and set `match.methods` to `["GET", "HEAD", "OPTIONS", "POST"]`.